**Q: Someone told me I can now approve an agent teammate's permission request from Remote Control in Claude Code. Is that so? Anything else handy in the same update?**

Yes. Claude Code 2.1.336 added answering an in-process agent teammate's permission prompt from Remote Control. The change covers teammates that run in-process.

That release brought two other conveniences. The command lists in `/help` gained search, so you can look for a command there. Claude Code Desktop's terminal also gained clickable file names and labelled links, an addition listed for macOS and Linux.